**Fixing a rejected update in a single request**

An update that enables dynamic workflows on a Claude Managed Agents agent (beta, not on Amazon Bedrock) can come back with a 400 error because of how an existing custom tool is named. One request resolves it: send `tools` with the offending tool renamed or removed, together with the change that turns workflows on. Review the agents in both `predefined_agents` lists as well, since a new session is refused with a 400 error if its own agent or any listed agent still has such a tool. The names to look for begin with the reserved prefix `ant__`.